Developers who want each managed-agent session to run in its own container on Cloudflare need something that notices new work and starts that container. One approach has a Worker listen for Anthropic's `session.status_run_started` webhook, check it with `client.beta.webhooks.unwrap()`, empty the self-hosted environment's work queue, and launch one container per claimed session. This design is implemented in `src/index.ts` of the Cloudflare Containers demo, which lives under `managed-agents/self-hosted-sandboxes/cloudflare-containers/` in the anthropics/claude-quickstarts repository on GitHub.